A wiki page at a payroll startup warns engineers: "Check which login you're on before applying the agents config." The team wants Terraform to do that check itself for a Claude API workspace that another Terraform configuration created.

Anthropic's Terraform provider does it when the provider block sets `workspace_id`: the provider stops if the credential acts in another workspace. Put the argument in the configuration that manages resources in the Terraform-created workspace:

```hcl
provider "anthropic" {
  organization_id = var.organization_id
  workspace_id    = var.workspace_id
}
```

There is one case where the argument plays a different role. With a personal or service account key scoped to the organization, `workspace_id` determines the workspace instead of the credential. Whichever credential you use, keep keys and tokens out of the provider block, since anything written there also ends up in plan files.